**A retry removed in one release and restored in the next**

When a request from Claude Code goes over a model's or a gateway's limit, the version in use decides whether it is retried automatically. In 2.1.329 the retry had been removed. In 2.1.330 it came back, because that release reverted the removal. The limit in question is the one on `max_tokens`, and the retry applies when the value exceeds it.